**Reply.io MCP for Claude: an overview**

Reply.io MCP for Claude, also called Reply MCP, is a plugin in the Claude marketplace. It links a person's Reply.io account to Claude so that outreach can be run from Claude without opening the Reply.io dashboard. Its marketplace listing sums up the work in four parts: building sequences, managing contacts, approving Jason AI SDR drafts and tracking performance. A sequence here is a series of outreach steps, such as email and LinkedIn steps, in which contacts are enrolled.

Access follows the person who connects. The user signs in with their Reply account, and Claude then works with the same data that the user can already reach.

One part of the plugin deals with the people receiving outreach. Through Claude, a user can add and update contacts and companies, enroll them in sequences, and mark them as replied or opted out. Inbox threads are covered as well, and the user can both read them and reply to them.

Another part deals with the setup behind the outreach. On the sending side, Reply MCP lets users manage mailboxes, warm-up, signatures, sending limits and domain blacklists. On the workflow side, it lets them set up automation triggers, tasks, call settings and CRM integrations.